**Does Enterprise user activity include coding and Cowork, or just chat?**

*I believed the Claude Enterprise Analytics API only counted chat messages and that Claude Code numbers weren't in it.*

Its per-user daily metrics go well beyond messages, and Claude Code is included. For chat, you get conversations, messages, projects, files, and artifacts. For Claude Code, you get sessions, commits, pull requests, lines of code, and tool actions. Coverage also extends to Chat and Cowork unified, which brings Cowork's features into claude.ai chat; there the data spans chat activity and Cowork sessions. Other Claude products are reported as well. The API is available to Claude Enterprise organizations and is called with an Analytics API key.